An integration may have seen a cloud session in an earlier run, find it missing from the list in a later one, and receive 404 when it asks the messages endpoint for that session. Anthropic's Compliance API behaves this way after deletion: the session is not listed and its messages cannot be fetched. The rule covers remote sessions that have been deleted.